**Can one part of a Claude API prompt stay cached for an hour while another part uses five minutes?**

Yes, through explicit `cache_control` markers, since setting a TTL (cache lifetime) per block requires them. Order matters: entries with the longer TTL must appear before shorter ones, so a 1-hour entry has to come ahead of any 5-minute entry.

```json
"system": [
  {"type": "text", "text": "<long-lived instructions>", "cache_control": {"type": "ephemeral", "ttl": "1h"}},
  {"type": "text", "text": "<shorter-lived context>", "cache_control": {"type": "ephemeral"}}
]
```

The second marker omits `ttl` and gets the 5-minute default. Swapping the two TTLs would break the ordering rule. Automatic caching alone, set by the top-level `cache_control` field, places a single breakpoint and can't express this split.